The inventory-planner skill in Anthropic's small-business plugin tells Claude how to treat three things that distort sales velocity, meaning units sold per day. A bulk or wholesale order well outside the normal order size is identified and reported, and numbers are offered both with and without it. Returns are netted out of the period in which the items were sold, not the period in which they came back. Promotional periods are marked when promotion data is available, since a period with a discount running is not a baseline. If that data is missing and the owner mentions a sale, Claude should ask.